**I'm new to Claude plugins. If I add Productised, what tools does it have for pulling information back out, like leads or stats?**

The Productised plugin's Claude marketplace listing shows several retrieval tools, each starting with `get_`. They include `get_analytics`, `get_hot_leads`, `get_form_questions`, `get_credits` and `get_domain_status`. Two of those names echo what the listing promises in its description: tracking analytics and surfacing your hottest leads from your Claude conversation. The listing also says domains are included, and `get_domain_status` is among the tools. Productised gives only the tool names on its marketplace page, so the exact data each one returns is not spelled out there.